**Amendment 5: dispatch tables keyed by `_py_type`**

Amendment 5 of the run1-toml difference report, in Anthropic's code-migration-kit-with-claude-code repository, proposed a rulebook S2 mapping for Python's type-keyed dispatch dicts:

```
Python:      {type: fn}
TypeScript:  Map<string|Function, fn>
_py_type:    'str' | 'bool' | 'int' | 'float' | 'list'
```

Keys would be `_py_type` tags, plus constructor references for classes, and `_py_type` would become a shared, specified helper. According to the report, subclass contracts that mutate the table, such as numpy and CommentValue in toml 0.10.2's encoder, depend on this mapping.